**I've run a Meta Ads audit. My understanding is that the action-plan skill in Facebook Ads Optimizer - Automations.app goes ahead and applies the fixes. Correct?**

No. The `facebook-ads-action-plan` skill in that Claude marketplace plugin produces a plan that is review-only. It takes a Meta Ads audit as its starting point and turns it into a prioritized action plan. As the listing describes it, the plan carries four things: evidence, decision thresholds, owners and next checks. The result is a ranked document for people to review, showing what supports the recommendations, who is responsible for them, and what should be checked next.